The Description-Discernment loop joins two of the four competencies in the 4D Framework (Delegation, Description, Discernment, Diligence). The Claude Academy course "AI Fluency for pK–12 educators" teaches it as the way to create high-quality outputs with AI. Learners use the loop to create and evaluate differentiated instructional materials, and they practice context-rich prompting and critical evaluation in the part titled "Using AI responsibly."